Desktop extensions in the Claude Desktop app are open by default for organizations on Claude Team and Enterprise plans. They remain open until the organization turns on the allowlist. An admin reviewing how Claude connects to other systems should check this setting along with connectors, because an organization that has never turned the allowlist on still has the open default.